**Q: If I list only read tools in `allowed_tools`, that removes the write tools from my Claude Agent SDK agent, doesn't it?**

`allowed_tools` has a different job. As the "Build a Scheduled Repository Reviewer" recipe in anthropics/claude-cookbooks explains, `tools` decides which built-in tools exist, while `allowed_tools` decides which tools run without prompting. So the setting that controls existence is `tools`. The recipe makes its review agent read-only by restricting both settings to the same three tools: `Read`, `Glob` and `Grep`. With both limited that way, the agent is left with no write tool.